**Error handling in `executeAuthorizedChain`**

`executeAuthorizedChain`, the example function in the Zoom plugin's authorization-patterns reference that runs Zoom operations in sequence, wraps each step in a try/catch. When a step fails with an HTTP 403 response, it throws a new error containing the step's name and the API's message. Every other error is rethrown unchanged.

```javascript
    } catch (error) {
      // Check if it's an authorization error
      if (error.response?.status === 403) {
        throw new Error(`Authorization failed at step "${op.name}": ${error.response.data.message}`);
      }
      throw error;
    }
```